Better autocomplete in the IDE and stronger type safety were the aims of a change to hooks in version 0.1.3 of the Claude Agent SDK for Python. After it, the input passed to a hook callback was fully typed. The SDK achieved this with TypedDict structures, among them `PreToolUseHookInput`, `PostToolUseHookInput` and `UserPromptSubmitHookInput`.